`scvi.model.SCVI.prepare_query_anndata(adata_query, reference_model)` aligns the data structure of a query dataset to match a pre-trained reference model. In the scArches (single-cell architecture surgery) query-mapping workflow of the scvi-tools skill in Anthropic's bio-research plugin, the call comes right after the raw counts are stored, which is done by copying `adata_query.X` into a layer named `"counts"`.

```python
# Store raw counts
adata_query.layers["counts"] = adata_query.X.copy()

scvi.model.SCVI.prepare_query_anndata(adata_query, reference_model)
```